"Adding the connector fails, or no tools appear" is a troubleshooting case for Claude Enterprise MCP tunnels, and it contains organization, certificate, and route checks. Its title describes connector problems, but the same three checks are also the fallback when you trace a failed request and neither the tunnel client's log (`tunnel-client`) nor the proxy's log (`mcp-proxy`) shows anything for that request. For a research preview tunnel in claude.ai, this guidance holds only on release 3.0.0 or later.